**Glossary of MCP terms in Claude Managed Agents (beta)**

**MCP connector.** The Managed Agents feature that links Model Context Protocol (MCP) servers to an agent. Through it, the agent reaches outside tools, data sources and services by way of a standardized protocol.

**Server declaration.** One entry in the `mcp_servers` array passed at agent creation (`mcpServers` in Java and PHP, `McpServers` in C#, `MCPServers` in Go). All three of its fields are required: `type`, always `"url"`; `name`, 1–255 characters and unique within the agent; and `url`, the remote server's endpoint, at most 2,048 characters. A declaration carries no authentication token. On Amazon Bedrock, AgentCore Gateways replace server URLs.

**Server name.** The `name` of a declaration. The matching toolset repeats it as `mcp_server_name` (`mcpServerName` in Java and PHP, `McpServerName` in C#, `MCPServerName` in Go), and it shows up on MCP tool events in the session event stream.

**MCP toolset.** An entry of type `mcp_toolset` in the agent's `tools` array. It can hold a `default_config` object and a `configs` array, and both apply to the tools that the server exposes.

**Tool config.** One item in `configs`. It accepts exactly three keys: `name`, `enabled` and `permission_policy`. Here `name` is the bare tool name as the server reports it, such as `get_issue`.

**Vault.** A preregistered collection of credentials. Authentication for MCP servers is supplied at session creation by referencing a vault, as a separate step from the declaration at agent creation. Because of that split, a reusable agent definition contains no secrets, and every session can sign in with credentials of its own.